A consultancy is building one agent on `claude-sonnet-5-6` for four jobs: reviewing NDAs, querying a data warehouse, handling PDFs and editing Word files. The NDA notes fit on a page, while the others come with manuals and code, and the developer wonders whether a single layout has to cover them all.

Agent Skills are directories, and their shapes can differ:

```
skills/nda-review/SKILL.md

skills/bigquery/SKILL.md
skills/bigquery/datasources.md
skills/bigquery/rules.md

skills/pdf/SKILL.md
skills/pdf/forms.md
skills/pdf/reference.md
skills/pdf/extract_fields.py

skills/docx/SKILL.md
skills/docx/ooxml/spec.md
skills/docx/ooxml/editing.md
```

The smallest holds only `SKILL.md`, the main instruction file. The next adds Markdown references, the third mixes references with code, and the last groups material in a subdirectory. A `scripts/` folder for utilities such as `fill_form.py` is also a valid arrangement. Claude accesses the extra files only when they are referenced, so the instructions should point to them.